Marta runs IT for a robotics lab whose engineers do their coding on shared servers. She has already turned on SSH remote sessions in Claude Desktop, which let Code sessions run on a remote host. Now every new hire asks her for hostnames, some people still work on their laptops, and she wants a say in which files leave the servers.

Once SSH remote sessions are on, a Claude Desktop administrator has three kinds of control. She can give users ready-made connections by adding the `sshConfigs` key, which puts named hosts in the environment picker. She can control where Code sessions run, for example by setting `disableDesktopLocalSessions` to `true` to turn off sessions on the device. She can also limit the files that users download from a host. These controls come after SSH remote sessions are turned on; `sshConfigs` doesn't turn them on.